**Two attorney-review gates compared: APPROVED and NOT APPROVED**

Anthropic's `use-case-triage` skill, part of the ai-governance-legal plugin in the anthropics/claude-for-legal repository, classifies proposed AI use cases. Before issuing an APPROVED result, or a NOT APPROVED result that cuts off a proposed use case, the skill tells Claude to read `## Who's using this` in the team's practice profile (the plugin's CLAUDE.md configuration file). If the Role there is Non-lawyer, a gate applies: Claude is to ask whether an attorney has reviewed the matter and is not to go further without an explicit yes. CONDITIONAL results carry no such gate.

| | APPROVED gate | NOT APPROVED gate |
|---|---|---|
| Opening warning | "Approving this use case for deployment has legal consequences." | "This is a full stop for a business ask." |
| If no attorney has reviewed | 1-page brief for the attorney | 1-page brief for the attorney |
| Brief begins with | The use case and its scope | The use case and its scope |
| Brief ties it to policy by | How it maps to the registry, and the policies or red lines it touches | The specific red line or registry entry that blocks it |
| Brief looks ahead to | What could go wrong in deployment | A narrower version that might clear the elevated tier, if any, and what the business will likely ask the attorney for |
| Brief closes with | What to ask the attorney before green-lighting | The three questions to ask the attorney before accepting the no |

The skill calls the second gate symmetric. Its stated reasoning is that wrongly rejecting a use case is also a consequential error and that the business will push back whatever the triage says. A non-lawyer delivering a hard no with no attorney involved is described as the mirror failure of a non-lawyer delivering a hard yes.